Claude Code's experimental advisor, a feature for getting input from a second model, turns off on January 5, 2027, but Anthropic's December 21, 2026 changelog entry says users can, for now, turn it back on with an environment variable. While it is on, advisor calls either count toward the plan's usage limits or are billed. Which of the two applies depends on the user's plan and on the advisor model.